**Q: The advisor I want isn't supported by my current main model in Claude Code. I'm halfway through a long conversation. What do I do?**

Change the main model. The advisor, the second model that Claude consults for guidance during a task, depends on the main model supporting it, so use `/model` to switch to a compatible one.

Because you're switching mid-conversation, there is a second step. Run `/compact` or `/clear` afterward to make sure the advisor applies:

```
/model
/compact
```

Either `/compact` or `/clear` serves that purpose. Keep in mind that the advisor is deprecated in Claude Code and turns off in January 2027.